**Claude for PowerPoint: account and usage limits**

Claude for PowerPoint uses the Claude account that a person already has, and it is subject to that account's usage limits. Anthropic stated this in its changelog entry on parallel slide building, alongside the note that the product is generally available on the Pro, Max, Team, and Enterprise plans in supported versions of PowerPoint.